A project created from the rev-rec (revenue recognition) folder in Claude Cowork keeps three things attached to contract to ledger work: the accounting policy, the field list and the standard-deal patterns. The rev-rec folder is the one holding the files Claude uses to extract ASC 606 fields, such as executed contract PDFs, the intake template and the policy memo.